The `/runbook` skill, part of Anthropic's Operations plugin, has two instructions for Claude that apply when an ITSM (IT service management) connector is connected. The skill marks this tool category with the placeholder `~~ITSM`. Claude is to link the runbook to related incident types and change requests, and to auto-populate the escalation contacts from on-call schedules. Neither instruction applies unless the ITSM connector is present.